**Isn't Claude Cowork basically the Claude Code idea applied to work that isn't programming?**

That's a fair reading. Anthropic says Claude Cowork uses the same agentic approach as Claude Code, and the two differ in what they're built for. Claude Code is built for software engineering: writing, debugging and shipping code. Cowork is built for non-coding knowledge work, meaning research, analysis, document creation and other multi-step tasks. Fixing a bug fits Claude Code's purpose, while turning a quarter of sales call notes into a memo, one of Anthropic's examples, fits Cowork's.